Under each reply, a family history website wants small links to the parish transcriptions that support it. The research agent runs on Managed Agents, its archive tool returns every transcription with a title and link, and attribution is switched on for all of them. The developer checks the replies for reference data and finds none.

Nothing is misconfigured. The tool returns search results (`search_result` content blocks), and Managed Agents requires a `citations` field on each one, with `enabled` set to `true`. Its `agent.message` events still carry no citations for search results, whatever the blocks say.

The Messages API is where the links can come from. There, the same blocks go in a tool result or directly in a user message. With `citations.enabled` set to `true` on all of them, a model such as `claude-opus-5-6` attaches citations, with the supplied source and title, to the text blocks that draw on the transcriptions.